**I'm adding a small helper to `lib/tools/mcp.py` in Anthropic's Python SDK. Does it need a leading underscore?**

It does, unless it is part of the public API. The CLAUDE.md contributor guide in anthropics/anthropic-sdk-python treats `lib/tools/mcp.py` as a module users import from. In such a module, only the names that make up the public API are spelled without an underscore, and `__all__` lists them. Everything else defined at module level gets a `_` prefix, which covers helpers, constants and TypeVars.

Imported names are the one exception. A name brought in from another module keeps its own spelling, so nobody renames it to add an underscore.